**Q: Midway through a long Claude conversation the user asks something tough. Should my app escalate to a stronger model for that turn?**

Change effort instead. The Claude model is best chosen per conversation. Switching models inside one conversation starts the prompt cache over and, for many pairs of models, drops the earlier model's thinking.

Effort sets how many tokens the model spends, and its per-message form on the Claude API lets you raise the level for a hard user turn while keeping the cached prefix.

Using several models in one application is still fine. Different kinds of traffic can run different Claude models, provided each conversation stays on the model it began with.